**Displaying what the agent said in a Managed Agents session**

To show users the agent's words, a raw HTTP client of the Claude Managed Agents beta (`anthropic-beta: managed-agents-2026-04-01`) has to pick the output out of a stream that also contains status events. The output comes as an array of blocks, for example:

```json
[{"type":"text","text":"I'll review..."}]
```

Reading `text` from that block yields "I'll review...". This array is the value of `content` in the JSON on the `data:` line, and the streamed event that carries it has the type `agent.message`.